A consultant likes to draft a whole report from notes and hunt for references the night before delivery. His drafts contain lines like "Studies show..." with nothing behind them.

Both habits appear among the citation mistakes listed in the asset-comps writing style guide, from Anthropic's anthropics/life-sciences repository. The guide says to avoid "Studies show..." without citing the studies, a trial phase without a registry link, and an approval year without a link to the FDA announcement or label. It also rules out citing Wikipedia, discussion boards or unreliable material, and backfilling citations after writing.

Citations are to be added immediately, as information is extracted. One of the guide's model lines is:

```markdown
[FDA approved the drug in June 2023](url) for adult patients
```